**I want my Claude Managed Agents agent to call a test runner I wrote. I assumed its permission setting goes in `default_config`, like the built-in tools. Is that right? I'm on the Python SDK.**

For a custom tool, `permission_policy` sits directly on the tool entry. The `default_config` wrapper is how the built-in `agent_toolset_20260401` entry sets its policy. Declare your runner with `"type": "custom"`, a name, a description and an `input_schema`, and add it to the `tools` list of `client.beta.agents.create`:

```python
run_tests_tool = {
    "type": "custom",
    "name": "run_tests",
    "description": "Run the test suite",
    "input_schema": {
        "type": "object",
        "properties": {
            "test_path": {"type": "string", "description": "Path to test file"}
        },
        "required": ["test_path"],
    },
    "permission_policy": {"type": "auto"},
}

agent = client.beta.agents.create(
    name="Code Reviewer",
    model="claude-opus-5-6",
    tools=[run_tests_tool],
)
```

Here `test_path` is a required string input.